A game developer has two chores in mind. One conversation with Claude is already under way and no longer needs to occupy his screen. Another task hasn't been started, and he would prefer that it never take over his terminal at all. Claude Code has a command for each case, both described by Anthropic on May 11, 2026, alongside agent view, the one place for managing all Claude Code sessions. Any existing session can be added to agent view with this command:

```
/bg
```

For the new task, he can launch a fresh session that skips the foreground entirely:

```
claude --bg [task]
```

Here `[task]` stands for the work he wants done. The first command applies to a session that already exists, and the second creates one.